**Escalating a conversation from Claude Sonnet 5.6: pick Opus 5.5 or Opus 5.6?**

*Hard tickets get bumped from Sonnet 5.6 to an Opus model partway through. I want the earlier thinking to stay usable.*

Escalate to Claude Opus 5.6. It reads thinking blocks (the parts of a response that carry the model's reasoning) produced by Claude Sonnet 5.6, Claude Fable 5.2, and Claude Mythos 5.2, while Claude Opus 5.5 can't read blocks from any of those three. A conversation that moves to Claude Opus 5.6 from one of them, or from Claude Opus 5.5, keeps its reasoning. The reverse direction differs: Claude Opus 5.6's own thinking blocks don't carry over to other models, and the API drops them from such requests.